A hobbyist building a recipe site notices that Claude Code offers a likely next message after each answer. He never uses these hints and wants to know whether they cost anything.

The feature is prompt suggestions. When it is on, Claude Code sends a short request after Claude responds, addressed to the model the session is using, to suggest the next prompt. The request reuses the conversation's prompt cache, the mechanism that reduces costs for repeated content. It therefore consists mostly of cache reads plus a few output tokens.

Claude Code skips the request while his account is close to or at its usage limit. Since he ignores the hints anyway, he can turn prompt suggestions off, which stops these requests.